A museum mirrors its staff's Claude chats, files and projects into an internal catalog through Claude's Compliance API. The developer's rule is short: any 404 removes the record. Items that curators still use keep vanishing from the catalog.

The rule needs exceptions. A 404 whose message names a resource usually means that it was deleted or never existed, but these 404s do not prove that content is gone:

- A bare `Not found`, which generally means an unauthenticated request or a nonexistent path.
- `Local sessions are not available.`, returned for sessions that run on users' machines.
- A 404 from the messages endpoint of a `pending` remote (cloud) session.
- A 404 for a file or a project in the new projects experience.

The catalog should check for these cases first and keep the record when one applies.